**API refusal of an advisor pairing**

An API refusal occurs when Claude Code attaches an advisor, the second model Claude consults in the deprecated advisor tool, and the API rejects its pairing with the main model. Claude Code then resends that request without the advisor. The conversation carries on, no error appears, and no advisor calls are made. Picking a different advisor afterward with `/advisor` doesn't change the conversation at once. The new choice takes effect after `/clear` or `/compact`, and in new sessions.